When a set of documents is too large, or when a legal team would rather use a dedicated platform, bulk review can go to Luminance or Kira. Either condition is a stated reason for the handoff. In Anthropic's claude-for-legal repository, the corporate-legal plugin assigns this transfer to a skill named `ai-tool-handoff`, which is separate from the plugin's own grid-building skill, `tabular-review`.